"The supplier case is done," a litigation manager at a manufacturer types after hearing from outside counsel that the court dismissed the claim. He is not sure which tool records that kind of ending.

This phrasing is one of the triggers for the matter-close skill in the litigation-legal plugin of Anthropic's claude-for-legal repository. The skill's description lists when it applies: the user wants to close a matter, the user says "[matter] is done", or the user needs to record how a matter ended. The endings it names are a settlement, a dismissal, a judgment, a withdrawal and a consolidation.

His dismissal fits that list, so the command is `/matter-close` with the matter's slug, its short identifier. The skill captures the outcome and archives the matter without deleting its record.